The `if` field is a conditional field for hooks that Claude Code added in version 2.1.85. It is written in permission rule syntax and filters when a hook runs. The Claude Code changelog gives this example of the syntax:

```
Bash(git *)
```

The stated benefit of filtering hooks this way is a reduction in process spawning overhead.